A port-only restriction or a `*` host on a Claude Tag allow entry leaves unmatched traffic to be decided by the environment. A method or path restriction does not: once an allow entry at any precedence level narrows a host that way, a request to that host matching no entry and no credential is refused by Agent Proxy. These outcomes hold in environments that Anthropic hosts. Absent such a narrowing entry, the deciding control is the environment's network access setting. Claude Enterprise organizations edit these Bundle rules through the Claude Tag API, which is in beta.